A program launched through Git Bash during a Claude Desktop session used to remain open after the app updated. Release v2.31226.1 (2026-10-09) altered that for third-party deployments, so that an app update brought such programs to an end. The change was specific to one platform and install type, namely MSIX installs on Windows.